Tool calls from one agent can execute in two places, and a label tells the participant which. Work done on the participant's own laptop, through the function `handle_tool()`, is shown as `local`. Work done in the agent's cloud container appears as `sandbox`. Both labels show up in the on-call dashboard of Ship Your First Managed Agent, Anthropic's workshop sample for Claude Managed Agents in anthropics/cwc-workshops.